**Retrieving the schema instead of sending all of it**

Text to SQL is the task of turning a question in natural language into a SQL query. Claude needs to know a database's tables and columns to do this, and for a small database the whole schema fits in the prompt. As a database grows larger and more complex, including everything in each prompt becomes impractical. The Claude Cookbook's Text to SQL guide (Python, published September 23, 2024) handles this with Retrieval Augmented Generation (RAG): only the schema entries most relevant to the user's question are retrieved and sent to Claude.

The unit of retrieval is the column. Each column is described by a short string naming its table, its name and its type, and carries the same three values as metadata under the keys `table`, `column` and `type`. These items go to `vectordb.load_data(schema_data)`, a method of the guide's own `VectorDB` class, which embeds them with VoyageAI's `voyage-2` model.

At question time, one function builds the prompt:

```python
def generate_prompt_with_rag(query):
    relevant_schema = vectordb.search(query, k=10, similarity_threshold=0.3)
    schema_info = "\n".join(
        [
            f"Table: {item['metadata']['table']}, Column: {item['metadata']['column']}, Type: {item['metadata']['type']}"
            for item in relevant_schema
        ]
    )
    return generate_prompt_with_cot(schema_info, query)
```

It keeps up to ten columns scoring at least 0.3, writes one line for each, and hands those lines to `generate_prompt_with_cot`, the guide's chain-of-thought prompt builder, where the full schema used to go.

Retrieval replaces only the schema portion, so few-shot chain-of-thought prompting remains in place. The retrieved columns sit in `<schema>` tags, worked examples in `<examples>` tags and the question in `<query>` tags. The prompt closes by asking Claude to explain its reasoning within `<thought_process>` tags and then to provide the query within `<sql>` tags.